**Q: To save my users a click, I was going to have my MCP App message Claude as soon as the UI opens, then again every few minutes with updates. Good plan?**

No, both triggers are the wrong ones. A view, which is one rendered instance of your MCP App's UI in Claude, should call `app.sendMessage` when the user clicks or presses a key in it. It shouldn't send when the view loads, and it shouldn't send on a timer. Claude may respond to the message by asking the user to allow it or by placing the text in their message box, and tying the call to the user's own action means the user expects what follows. Put the call in a handler such as a button's `click` listener.